**Q: Need per-thread timing for a Bedrock Managed Agents session. Do I have to subtract timestamps myself?**

Timing figures come in the response already. When you call List Session Threads (`GET /anthropic/v1/sessions/{session_id}/threads`) in the beta Managed Agents API on Amazon Bedrock, look at each thread's `stats` object. In the documented example response it reports three numbers, `active_seconds`, `duration_seconds` and `startup_seconds`:

```json
"stats": {
  "active_seconds": 0,
  "duration_seconds": 0,
  "startup_seconds": 0
}
```

All three happen to be zero in that sample. An `active_seconds` field also appears in the thread's separate `usage` object, so use the full path, `stats.active_seconds`, when you mean this one. Token counts and cost are under `usage`, not `stats`.